**Graphify in Claude: Reading a Codebase as a Graph**

Graphify is a plugin in the Claude Marketplace that links Claude to a user's Graphify workspace. Once the two are connected, the user can work on four kinds of question without leaving Claude: how a codebase is structured, what depends on what, what a change is likely to affect, and what has already been recorded about the repository.

The plugin operates on indexed repositories and the code relationships inside them. Through it, Claude can find where a symbol such as a function is defined, inspect its callers (the code that invokes it) and its callees (the code it invokes), trace paths through the code, and locate related files and tests. Claude can also investigate the likely impact of a change, drawing on source locations and graph evidence.

Two limits shape how these abilities should be understood. The first concerns what the plugin touches: its Marketplace listing states that the tools do not edit source files. An impact investigation therefore examines a change without making it.

The second concerns how far the answers reach. Results reflect the coverage of the indexed graph. The listing describes semantic symbol matches as suggestions, and it says that impact and test results are not guarantees of complete coverage. A list of tests returned for a piece of code, for example, should not be taken as proof that no other relevant tests exist.